A button on a climbing gym's staff page should launch the Claude agent that drafts the week's route-setting schedule. The agent and its environment already exist, and the developer wants to test the launch from a terminal first.

In Claude Managed Agents (beta), launching means starting a session with `POST /v1/sessions`. With cURL, a bash array named `HEADERS` holds the common `-H` options:

```bash
HEADERS=(
  -H "Content-Type: application/json"
  -H "x-api-key: $ANTHROPIC_API_KEY"
  -H "anthropic-version: 2026-10-21"
  -H "anthropic-beta: managed-agents-2026-04-01"
)

curl -X POST https://api.anthropic.com/v1/sessions \
  "${HEADERS[@]}" \
  -d '{
    "agent": { "type": "agent", "id": "agent_abc123", "version": 1 },
    "environment_id": "env_abc123",
    "async_tools": { "type": "enabled" }
  }'
```

The body points at the existing agent through `agent`, names the environment in `environment_id`, and sets `async_tools` to `{"type": "enabled"}`. The response is an object such as `{"id": "sesn_abc123", ...}`, where `id` identifies the new session. He replaces `agent_abc123` and `env_abc123` with his own IDs.